Voice mode in Claude has four settings of its own. The listening mode is either hands-free or, in the iOS and Android apps, push-to-talk. The language setting chooses the language of the conversation, with languages beyond English in beta. The voice setting picks how Claude sounds from several options. The model setting, available on paid plans, chooses the model behind the conversation.